# Code review: an MCP client's retry handling

This review covers a client implementing Multi Round-Trip Requests (MRTR) from the MCP 2026-07-28 specification. In MRTR, a server may answer a request with an `InputRequiredResult` holding `inputRequests` (requests for the client to fulfill), `requestState` (a server string), or both. The client's message log follows.

```text
A  send     tools/call (id: 1)
B  receive  InputRequiredResult (id: 1, ElicitRequest, requestState)
C  client   decodes requestState and re-encodes it
D  send     resources/read (id: 5, requestState)   <- unrelated parallel request
E  send     tools/call (id: 1, requestState)       <- user never prompted
```

**Line C.** Remove the decoding. The string is opaque and meaningful only to the server, which may use base64-encoded JSON, an encrypted JWT, serialized binary or any other format. Clients MUST NOT inspect, parse, modify or make assumptions about it. The retry has to carry the exact value received.

**Line D.** The state leaked into a different request. Both fields of an `InputRequiredResult` apply solely to the retry of the request that produced them and MUST NOT be used for anything sent in parallel.

**Line E, missing input.** The result at B contained `inputRequests`, so the client MUST construct those inputs first. Retrying immediately is permitted only when that field is absent.

**Line E, id.** Reusing id 1 is a violation. The retry is an independent request, and its JSON-RPC `id` MUST be different from the initial one.

The corrected ending prompts the user and then sends:

```text
send  tools/call (id: 2, ElicitResult, requestState)
```

One more branch needs a test: when a result arrives with no `requestState`, the client MUST NOT add one to the retry.